**Attesting that an end customer is on the EFS eligibility list**

After finding an end customer on Anthropic's eligibility list, a platform offering Enterprise Frontier Safeguards (EFS) on Amazon Bedrock attests to that while creating the customer's user profile. The attestation is keyed by the policy `efs_edc_20261119`, has type `list`, and carries `eligibility_list_id`. A `uprof_` profile ID comes back and should be stored. The Anthropic Python SDK does this through the beta method `user_profiles.create`:

```python
client = anthropic.Anthropic()

attestations = {
    "efs_edc_20261119": {
        "type": "list",
        "eligibility_list_id": "elst_011CZkZEw1jJdr7oATSiWoB2",
    },
}

profile = client.beta.user_profiles.create(
    name="Example Co",
    policy_attestations=attestations,
    betas=["platform-efs-attestation-2026-11-05"],
)
profile_id = profile.id  # starts with uprof_
```